**Knowing when Claude has finished calling tools**

A task may take several rounds of tool calls, so code has to tell a request for tools apart from a finished answer. The Claude Cookbook's Python example with extended thinking on Claude Sonnet 5.5 checks each new response and keeps going only as long as Claude stopped in order to use a tool. In the recorded run, one round was enough: the first response stopped with `tool_use` and the second with `end_turn`, which ended the loop. The field being checked is `stop_reason`.

```python
iteration = 0
while response.stop_reason == "tool_use":
    iteration += 1
    ...  # execute tools, then reassign response with the follow-up call
```